While tuning a grant-research agent for a nonprofit, a developer turns on every network switch he can find, hoping the agent will start opening more web pages. Nothing changes. The agent runs in a Claude Managed Agents (beta) cloud environment with `limited` networking, which has three settings:

- `allowed_hosts` opens the hosts you list to code in the sandbox, for any request, except Go's module services.
- `allow_package_managers` opens the package manager hosts to sandbox code.
- `allow_mcp_servers` opens no host to sandbox code, because Managed Agents connects to MCP servers from Anthropic's servers.

The last two add no hosts for web search and web fetch, which explains the symptom. He sets both back to `false`, since the environment's `packages` setting lists no packages, and names in `allowed_hosts` only the hosts the agent needs, including any MCP server he operates or trusts.